**Why browsing the registry for digests is a mistake**

Passing the signature check says nothing about whether a Claude Enterprise MCP tunnel release is the current one, since earlier signed releases pass too. Reading the chart version and `sha256:` digests from the registry therefore isn't the way to choose them. The trusted place for the version, all three digests, and any replacement `--certificate-identity-regexp` value after a change of signing identity is the MCP tunnel releases page.